**How to move a Claude Team plan from monthly to annual billing through the Billing settings**

A Claude Team plan that is paid for with a monthly subscription can be converted to an annual plan. The people who can make this change are the plan's Owners and Primary Owners, so these steps are written for someone who holds one of those two roles.

1. Open the Billing settings for the Team plan. A banner there confirms that the plan is currently a monthly one.
2. Click the "Switch to Annual" button.
3. Read the confirmation screen. It displays the total cost of upgrading from monthly to annual billing, which lets you see the amount before you commit to it.
4. Click "Confirm subscription" to complete the change.

Two different clicks are involved, and they do different jobs. "Switch to Annual" leads to the screen that shows the total cost, while "Confirm subscription" is the step that finishes the upgrade. An Owner who wants to check the price with a colleague first can read it on the confirmation screen before making the second click.

This procedure describes one direction of change on one kind of plan: a Claude Team plan going from a monthly subscription to an annual one.